**The `"parties involved" in parsed_sections` check**

`"parties involved" in parsed_sections` is the key test that the Claude Cookbook summarization guide runs after parsing Claude's XML-tagged sublease summary. Here `parsed_sections` is the value returned by `parse_sections_regex`, the guide's Python parser that maps tag names to lists of items. The code reads the key only if the value is a dictionary that contains it, and otherwise prints an error message along with the parsed result.

```python
if isinstance(parsed_sections, dict) and "parties involved" in parsed_sections:
    print("Parties involved:")
    for item in parsed_sections["parties involved"]:
        print(f"- {item}")
else:
    print("Error: Parsing failed or 'parties involved' section not found.")
    print("Parsed result:", parsed_sections)
```